The Zoho Solo MCP connector, listed in the Claude marketplace as Zoho Solo, can work with several kinds of business data. Its listing names six: contacts, tasks, events, expenses, invoices and payments. That list is not closed, since the description ends with "and other business data." The connector's stated purpose is to let AI assistants run day-to-day business operations through natural language.